**Six study skills compared: the law-student plugin's capability list**

When setup finishes, the cold-start-interview skill in the law-student plugin of Anthropic's claude-for-legal repository asks, "Want to see what I can help with?" A student who accepts sees a tailored list rather than a generic template, so that one offer conveys both what the plugin can do and where to begin. The step is skipped if the user already named a concrete first task during the interview.

| Command | What it does | Distinguishing detail |
|---|---|---|
| `/law-student:case-brief` | Turns an opinion into a case brief | Uses the format the student actually uses for class |
| `/law-student:irac-practice` | Grades an IRAC essay on structure, issue-spotting, rules, analysis and organization | Does not rewrite the essay |
| `/law-student:outline-builder` | Builds or extends a class outline | Works iteratively, in the student's format |
| `/law-student:cold-call-prep` | Prepares for the next class | Predicts the professor's questions and drills them |
| `/law-student:flashcards` | Generates and drills flashcards by subject | Sorts cards into Leitner buckets, promoting or demoting them across sessions |
| `/law-student:bar-prep-questions` | Poses MBE or essay questions | Draws on the student's weak-subject list |

Two of the six, the case brief and the outline builder, are described by their use of the student's own format. Cold-call prep, flashcards and bar prep questions all center on questioning the student, but they aim at different targets: a professor's likely questions, a subject's card deck and the student's weak subjects.

The list ends with a recommendation for a first task: run `/law-student:case-brief` on the next case the student has to read, since the result shows whether the brief format matches how the student actually studies. The student can instead describe what is on their plate and let Claude pick.